Selecting **Archive** on an MCP tunnel (a research preview feature of Claude Platform that routes traffic to MCP servers in a private network) permanently ends its ability to accept connections, starting at once. The control is reached this way in the Claude Console:

1. Open the MCP tunnels page at `platform.claude.com/workspaces/default/resources/mcp-tunnels`.
2. Use the workspace picker in the sidebar to choose the workspace that holds the tunnel.
3. Open the row menu for that tunnel.
4. Select **Archive**.